The separation unit for zero data retention (ZDR) traffic, which keeps eligible and ineligible customers' requests to covered Claude models apart, depends on the platform:

* **Claude API, Claude Platform on AWS, and Claude Models on Google Cloud (Anthropic managed):** a workspace per group.
* **Amazon Bedrock:** an AWS account per group, with account IDs sent to your Anthropic account team.
* **Claude Models on Google Cloud (Google managed):** a Google Cloud project per group. Send the project numbers and say which group each serves.
* **Microsoft Foundry:** an Azure subscription per group, with eligible customers in one that has Legacy ZDR. Send the subscription IDs.